A spending guard in a harbor cargo-loading planner cuts off the stronger consulting model the instant a counter reaches its limit. Occasionally the very next request comes back as a 400 `invalid_request_error`.

The planner uses the advisor tool (beta on the Messages API, header `advisor-tool-2026-03-01`), which lets a faster executor model ask a stronger advisor model for guidance. The guard sometimes fires while an advisor call is pending, meaning the assistant content has the advisor's `server_tool_use` block and no `advisor_tool_result` for it. With the tool gone from `tools`, that block has no definition to run against, so the resume request is rejected. The tool has to stay until the call completes. This Python check finds pending calls:

```python
asked = {b.id for b in response.content
         if b.type == "server_tool_use" and b.name == "advisor"}
answered = {b.tool_use_id for b in response.content
            if b.type == "advisor_tool_result"}
pending = asked - answered  # keep the advisor tool while this is non-empty
```